# Moving a Resource Out of Beta with the Anthropic Terraform Provider

Four kinds of resource in the Anthropic Terraform provider can switch from their beta type to the type without `beta_`: telemetry destinations, skills, RBAC groups, and RBAC group members. Keeping the existing resource through the switch takes Terraform 1.8 or later and this sequence.

1. Upgrade the provider, and make any edits that its changelog lists.
2. Change the type in the `resource` block, then update every reference to it.
3. If the block sets the `betas` argument, remove it.
4. Add a `moved` block that maps the old address to the new one. Without it, Terraform tries to destroy the resource and create another.
5. Confirm that the plan has nothing to add, change, or destroy, and apply it before any other change.

```terraform
moved {
  from = anthropic_beta_telemetry_destination.example
  to   = anthropic_telemetry_destination.example
}
```

Step 5 has one exception. A resource with a value that the configuration marks as sensitive plans an update, and that update changes nothing.

Sensitive values also carry a risk during the switch. Terraform doesn't carry `sensitive` marks across a change of type, so until you apply the move, any plan that changes or destroys the resource shows the old value.

A `moved` block works in one direction only here: it can't move a resource back to the beta type.

Data sources take two edits. Change the type to the one without `beta_`, and remove `betas`.